"Symptom, not investigation" is the principle that Claude Platform's eval health checklist sets for agentic eval cases, specifically those that ask an agent to diagnose or fix something. The prompt should contain what a user would plausibly report and nothing deeper. The remaining details are left for the agent to fetch through its own work. An auditor applies the principle by asking how much of the investigation each prompt already hands over.